Hana runs a session bot on a headless Linux machine and wonders which callbacks belong to audio received by a virtual speaker. The Zoom Video SDK for Linux has `IZoomVideoSDKVirtualAudioSpeaker`, described as a "Virtual audio speaker for headless". The API reference in the partner-built Zoom plugin (anthropics/knowledge-work-plugins) lists three virtual speaker callbacks in `IZoomVideoSDKDelegate`, the SDK's C++ event interface:

```cpp
virtual void onVirtualSpeakerMixedAudioReceived(AudioRawData* data_) = 0;
virtual void onVirtualSpeakerOneWayAudioReceived(AudioRawData* data_,
                                                IZoomVideoSDKUser* pUser) = 0;
virtual void onVirtualSpeakerSharedAudioReceived(AudioRawData* data_) = 0;
```

They mirror the raw audio callbacks `onMixedAudioRawDataReceived`, `onOneWayAudioRawDataReceived` and `onSharedAudioRawDataReceived`: there is a mixed, a one-way and a shared version, and the arguments match. All three pass `AudioRawData*`, the handler for PCM audio, and the one-way version alone adds the `IZoomVideoSDKUser*`. Because the parameter lists are the same, Hana can write her handling functions with the same arguments for both groups.